While configuring a podcast transcript summarizer, a developer reaches a setting that asks which workspace to use. He knows the workspace by its display name but has no identifier to type in.

The Claude API's `anthropic-workspace-id` header takes a workspace ID, a value beginning with `wrkspc_`. There are two places to look it up.

In the Claude Console, the Workspaces page at `platform.claude.com/settings/workspaces` has an **ID** column. The default workspace is listed there along with the rest.

For a script, the List Workspaces endpoint of the Admin API returns the IDs too. It differs from the Console page in one way: the default workspace is included only when the call passes `include_default=true`. If the summarizer is meant to run in the default workspace, he needs that parameter, or the workspace won't appear in the results.